A bike-share operator's nightly job holds a queue of `claude_file_` IDs, collected from Get chat messages before the chats were removed. They belong to station maps that Claude gave planners in Claude Enterprise. The job halts on its first 404, and the developer also worries that the files must be deleted before their chats.

Timing is flexible. The Compliance API's Delete file endpoint accepts each collected ID either before or after the chat is deleted. A file that is already deleted returns 404, which is likely here because, in the unified Claude experience, almost all files that Claude gives a user go with the chat. The job can log it and continue.

One behavior needs care: Delete file removes the file even when another chat or project uses it. A map shared with an active project would disappear permanently. The call requires `delete:compliance_user_data` on a Compliance Access Key.